**"Only touch the new release's files." Does that hold when dropping the pooler?**

*That's the habit I follow for self-hosted Claude Managed Agents upgrades. This time, before 0.20.0, we're leaving PgBouncer transaction mode for a direct database connection on Kubernetes.*

This step is an exception to that habit. Point the servers' connection string, which is `database.url` on Kubernetes, at the database itself in the files of both releases. Editing both means that a rollback also connects directly.

Editing and applying are separate actions, though. Apply the change only to the release that's running now. Before that, allow 58 connections per server in the database, and pick a quiet time, because requests can fail during the switch.